**Finding where files and repositories are mounted in a session**

In the example Managed Agents session, an entry of type `file`, identified by a `file_id`, is mounted at `/uploads/receipt.pdf`. An entry of type `github_repository` is mounted at `/workspace/example-repo` and has a `url` plus a `checkout` of `{"name": "main", "type": "branch"}`. Each location is given in `mount_path`, and each entry has an ID like `sesrsc_...`. Get Session, the beta Claude API endpoint `GET /v1/sessions/{session_id}`, returns these entries in the session's `resources` array.